**Dateless Claude model IDs**

A dateless Claude model ID, such as `claude-opus-5-5`, is a pinned snapshot. This holds from the 4.6 generation onward. Such an ID is not an evergreen pointer, which means the model behind it doesn't change underneath an app that uses it. In `ClaudeForFoundationModels`, Anthropic's beta Swift package for Apple's Foundation Models framework, the constant `.opus5_5` stands for `claude-opus-5-5` and so refers to that fixed snapshot.